A media company's chat bot congratulates staff who finish a Claude Academy course, and lately it has congratulated the same person twice. The bot asks the Admin API for enrollments using the `updated_at_gte` filter and inserts each result as a new row.

Two behaviors explain the repeats. An enrollment, which is one member's record in one course, can be returned again when it changes. The `updated_at_gte` filter can also return enrollments that haven't changed at all.

The fix relies on `id`, which an enrollment keeps through changes (`ID` in C# and Go, `id()` in Java). The bot should store each record under its `id`, such as `acen_01HXYZABCDEFGH`, and look it up when the record arrives again. If the stored copy already has `status.type` equal to `completed`, no new message goes out. The endpoint is for Claude Enterprise organizations without HIPAA readiness enabled.